**Q: When I dispatch background sessions from Claude Code's agent view, can I preset things like the model or permission mode for them? And can I load my MCP config or extra directories as I do with plain `claude`?**

Both are possible through flags on `claude agents`, the command that opens agent view for monitoring and dispatching parallel background sessions.

Four flags set defaults for the sessions you dispatch:

- `--permission-mode`
- `--model`
- `--effort`
- `--agent`

Another four are accepted just as they are on the top-level `claude` command:

- `--settings`
- `--add-dir`
- `--plugin-dir`
- `--mcp-config`

So `--model` and `--permission-mode` handle your presets, while `--mcp-config` and `--add-dir` cover the MCP (Model Context Protocol) configuration and extra directories. Opening agent view requires an interactive terminal.